`compaction` blocks do not always contain a summary. Threshold compaction, the beta Claude Messages API feature (header `compact-2026-01-12`) that condenses older context at a token threshold, sets the block's `content` to `null` when no summary is generated; the Python SDK shows this as `None`. The API ignores a block in that state, and nothing is compacted. The original messages therefore have to remain in the conversation.

```json
{
  "type": "compaction",
  "content": null
}
```